The `ANTHROPIC_WORK_SECRET_FILE` variable takes the place of `ANTHROPIC_WORK_SECRET` in production worker containers for a self-hosted Claude Managed Agents server. Its value is a file path, not the secret itself. The file at that path holds the work item's secret, a credential that the server accepts for one session only, and nobody but the container's user may be able to read it. One way to create the file is to pipe the secret to the container's standard input and let the container write it out before launching the worker.